**Which types model a direct Messages API call in Rust**

Because the Rust Model Context Protocol (MCP) tutorial client calls the Messages API directly with `reqwest`, it defines its own request and reply types. Going out, four values are serialized: the model name (`model`), the token cap (`max_tokens`), the conversation turns (`messages`) and the available tools (`tools`). Coming back, the client deserializes nothing but the list of content blocks, kept as untyped JSON:

```rust
#[derive(Deserialize)]
struct MessagesResponse {
    content: Vec<Value>,
}
```

The outgoing four-field struct is named `MessagesRequest`, and the single-field reply struct shown here is `MessagesResponse`.